**`search-tools`, `enterprise` and two motives for forming an MCP group**

The `search-tools` group came together to collaborate on a deliverable. The `enterprise` group came together because its members shared interests and wanted a sub-community, with no specific deliverables at that point. This contrast among requests for gathering spaces led Model Context Protocol (MCP) governance to split groups in two: deliverable-driven ones are Working Groups, and those driven by shared interest are Interest Groups. SEP-1302 (2025-08-05) made the split, and as a Final proposal it stands as a record of the design as accepted.